**Hook events shared by the Python and TypeScript Claude Agent SDKs**

Hook events in the Claude Agent SDK mark stages of agent execution at which the SDK can call your own callback function. Ten of them exist in both the Python SDK and the TypeScript SDK: `PreToolUse`, `PostToolUse`, `PostToolUseFailure`, `UserPromptSubmit`, `Stop`, `SubagentStart`, `SubagentStop`, `PreCompact`, `PermissionRequest` and `Notification`. Every other event is TypeScript-only, and that group includes `SessionStart` and `SessionEnd`.